Anyone who sends a DMCA counter-notice is agreeing to the jurisdiction of a federal court, and Anthropic's ip-legal plugin says this consent should not be treated as a formality. As the plugin describes it, the consent applies to the claimant's district; for subscribers outside the US, a designated district applies instead. The caution appears in the notes of the `/ip-legal:takedown` skill in the anthropics/claude-for-legal repository.